**Writing an on-call runbook for Claude's Workload Identity Federation. How should I branch on errors from `POST /v1/oauth/token`?**

Branch on the status. The endpoint returns errors in the standard API error shape, and they fall into two families.

- **`400 invalid_request_error`**: read the response message, which names the problem directly, such as a missing required field. Don't send anyone to the Claude Console's authentication history, because these requests are rejected before the rule's organization is confirmed and leave no entry.
- **`401 authentication_error`**: this is an assertion denial, and it is opaque. The message is always `Authentication failed`, so the responder should look up the deny reason in the authentication history.

Add one note for the second branch: a `401` with no matching history entry usually means an unrecognized `federation_rule_id`.